Freshness and speed pull against each other when Claude Platform retrieves a webpage. The web fetch tool keeps cached results for performance and to avoid repeat requests, handles that cache automatically in ways that may change, and can therefore hand back an older copy. When a user explicitly asks for fresh content, or the source changes rapidly, accept higher latency and set `use_cache` to `false`. That option needs `web_fetch_20260309` or a later version and is unavailable on Azure-hosted Microsoft Foundry deployments.

```json
{ "type": "web_fetch_20260318", "name": "web_fetch", "use_cache": false }
```